Residents type an item into a town's recycling helper and learn which bin it goes in: paper, glass, compost or trash. On Claude Haiku 4.5 the developer began the model's answer with "Bin:" to get a single word and to cut off any polite opening.

That final assistant turn in `messages` is a prefill, and Claude Haiku 5.5 answers it with a 400 error. The replacement depends on what the prefill was doing.

Picking one of four bins is classification, so a tool with an enum field, one limited to a fixed list of values, fits. For controlling output format in general, such as a full disposal guide with set fields, structured outputs take the prefill's place. The part that skipped the preamble becomes a system prompt instruction asking for a direct answer. In every case the Messages API request now ends with a user turn.